# Productised: A Plugin in the Claude Marketplace

Productised is a plugin listed in the Claude marketplace on claude.com, at https://claude.com/marketplace/plugins/productised. Its tagline is "AI-Powered Inbound for Claude", and the page carries an "Add to Claude" link.

The plugin's subject is the lead magnet, a marketing term for something offered to prospective customers to draw their interest and turn them into leads. According to the Productised listing, users can create, edit and manage AI-powered lead magnets and outcomes directly from Claude. The same description covers what happens once responses arrive: a user can review submissions, surface the hottest leads and track analytics, all inside a Claude conversation. The listing adds that custom branding, hosting and domains are included.

These capabilities are accompanied by a list of named tools. Several of the names concern building and managing products and pages. Four refer to products:

- `create_product`
- `generate_product`
- `clone_product`
- `delete_product`

Pages and nodes each have a matching pair. For pages the pair is `create_page` and `delete_page`, and for nodes it is `add_node` and `delete_node`. The verbs differ between the two: a page is created, while a node is added.

Three further names round out this building group. One is `generate_plan`, which shares its verb with `generate_product`. The other two, `apply_theme` and `get_design_system`, refer to a theme and a design system.